**Can I paste Anthropic's "Finishing work" text into my Claude Fable 5.2 app verbatim and call it done?**

Pasting it is a start, with two follow-ups. The text is suggested system prompt wording that pushes the model to keep going, including this line:

```text
Stopping before the task is complete is very rarely merited, as in when the task can't move forward without user input, or where the blocker is deliberate and should not be worked past.
```

First, adapt it to your use case, since it is meant as a starting point. Second, keep a confirmation step in your own application for risky or irreversible actions. Claude Fable 5.2 asks less often with this text in place.